# Handover memo: missing activities in the Security posture check

You are taking over the job that runs once a day and compares our SIEM's attestation activities, collected from the Compliance API Activity Feed, with the Security posture endpoint's current results. This memo covers the cases where our store seems to be missing something.

When one source has a record that the other lacks, the job creates a placeholder to represent the absent piece. Never merge placeholders into the stored activities; they live apart.

Two rows of the decision table point to a gap in our store:

- **Row 10:** the response has an `attestation`, and we hold no activity for the control, or only activities older than `attested_at`.
- **Row 11:** `status` is `failed`, `current_value` is `null`, and our newest activity is either absent or has a value other than `control_failed`. We are missing an attestation as Failed.

For either row, read the feed again before raising anything. The feed can deliver late, so the placeholder is stored and flagged only when 15 days pass with nothing arriving. Fifteen days is how far the daily re-read of the feed reaches. The exception is our first run for an organization, where the placeholder goes in straight away without review.

The clocks start differently. Row 11 counts from the first run that shows the `failed` `status`, while row 10 counts from `attested_at`.

One gap stays invisible. If the response omits an attestation on an automatic control, the job cannot tell that we lack its activity. The entry either gives no hint of the attestation or shows `status` `failed`, which looks like the status that the automatic check itself gives.